**Q: How many food banks use FreshTrak, and why did bringing on new ones get faster?**

FreshTrak, the pantry software platform made by Mid-Ohio Food Collective, already served 22 food banks when Anthropic's case study was written, and several more were in the process of onboarding. Onboarding and training time fell by half after the team started building with Claude. The case study attributes the drop to state-specific adaptation: each state brings its own eligibility logic, reporting formats and consent language, and fitting FreshTrak to them once took months of hand work. That work now takes days.